**The team can't agree on one model**

Three developers at a travel-booking company are arguing. One wants the chat window to feel instant, one wants dependable handling of the everyday booking rules, and one wants deep thinking for complicated multi-city itineraries. Each single-model proposal leaves somebody unhappy about speed, quality or the bill.

They don't have to settle on one. Many teams use different Claude models for different parts of the same application:

- **Claude Haiku** handles user-facing interactions where speed is crucial, such as the chat window.
- **Claude Sonnet** handles the main business logic, such as the booking rules.
- **Claude Opus** handles complex tasks that require deeper reasoning, such as the multi-city itineraries.

Splitting the work this way optimizes each part of the application for its specific requirements while managing overall costs and performance.